A round proposal in a Claude cost-reduction search must contain predictions written before measurement. For every cell (each configuration to be run), it gives a point estimate and an 80% interval, on score and also on cost. It names falsifiers too, in the form "if X happens, the lever is dead; say so". When the round finishes, outcomes are compared with the intervals. After misses, the intervals for the next round are shifted and widened.